# When a scheduled run reuses a Microsoft 365 write approval

A scheduled run in the Claude tab may call a Microsoft 365 write tool without waiting, on the strength of an approval that the user gave earlier. This happens in Claude Desktop on third-party (3P) 20.12914.0 or later. An administrator can end it with either of two keys: setting `mcpPersistentAlwaysAllowEnabled` to `false`, or setting `mcpScheduledTaskApprovalLifetimeDays`. With neither in place, the approval that extends to scheduled runs is the user's **Allow for all tasks**.